**`EnvironmentWorker` and memory store paths**

`EnvironmentWorker`, the SDK helper that handles polling, setup and tool runs for Claude Managed Agents self-hosted sandboxes (beta), updates the path policy in `AgentToolContext` for memory stores on its own. It adds the session's memory store directories to `allowed_roots` (TypeScript: `allowedRoots`; Go: `AllowedRoots`), the extra directories that file tools can reach. For stores attached with `access: "read_only"`, it adds their directories to `read_only_roots` (TypeScript: `readOnlyRoots`; Go: `ReadOnlyRoots`), under which `write` and `edit` refuse paths.